`change_of_control` is a `classify` column in the "M&A Diligence — Standard" schema of Anthropic's claude-for-legal tabular-review skill. It asks whether an agreement addresses a change of control of the target, what triggers the provision and what happens then. Its six options are `silent`, `consent_required`, `consent_not_unreasonably_withheld`, `automatic_termination`, `notice_only` and `counterparty_right_to_terminate`.

```yaml
    - id: change_of_control
      label: "Change of Control"
      type: classify
      options: [silent, consent_required, consent_not_unreasonably_withheld, automatic_termination, notice_only, counterparty_right_to_terminate]
      prompt: "Does the agreement address a change of control of the target? What triggers and what happens?"
```